**Comparison: where Nuro and Garner Health limit auto mode in Claude Code**

Auto mode in Claude Code replaces per-command approval prompts with a classifier that evaluates each action and blocks ones that look potentially harmful. Anthropic's August 7, 2026 article "Running auto mode in production" describes two engineers at different companies who drew a similar boundary around it, and it notes that one adjustment mirrors the other.

| | Nuro | Garner Health |
|---|---|---|
| Person | Kai Zhou, staff software engineer | Evan Magnussen, platform engineering manager |
| What is held back | Work that touches other teams, such as a pull request review done on his behalf | Actions that communicate with other people, such as Slack messages or emails |
| Method | Switching back to interactive mode and reviewing each one before it goes out | Configuring auto mode not to approve those actions |

The methods differ. Zhou leaves auto mode for that kind of work, while Magnussen changed what auto mode will approve. Magnussen gave his reason plainly: "I personally don't like Claude to just act on my behalf when I'm communicating with another person."

That rule about messages was the only adjustment Magnussen made, since the classifier needed little tuning out of the box at Garner. Other groups in the company shaped it in their own way. Garner's teams working on core intellectual property had been the most skeptical about skipping permissions before auto mode arrived, and they learned to tune the classifier's injected prompts so that it is more or less permissive for their work.